**Worked example: controlling spend in Claude for Government**

Consider a hypothetical state department with two sub-agencies, one for licensing and one for transportation. It adopts Claude for Government, Anthropic's platform for federal and state agencies, whose governance controls are purpose-built for the public sector. Among other things, those controls let administrators set configuration defaults and allocate and control spending across departments.

**The outer limit.** The department pays no seat fees. It buys usage in fixed increments under a hard not-to-exceed cap, which means that spend does not exceed what the department has obligated.

**The split.** A department-level administrator allocates part of the prepaid usage to licensing and part to transportation. Each sub-agency manages its own users.

**The defaults.** Using layered configuration, the department sets defaults for both sub-agencies, covering what Claude can connect to and which features are available.

**The tiers.** Administrators define user tiers, each with spend and model limits per group. In this example, one tier covers staff who draft memos and another covers a software team, and the two are given different limits.

**The monitoring.** As work proceeds, administrators track usage by user and by model. If the transportation team consumes its share quickly, that shows up in the tracking, and burndown alerts warn administrators before a balance runs low.

**The record.** The department's security team and authorizing officials have audit logs, plus documentation supporting the agency's ATO (authorization to operate) process.